**When the default context window is also the largest**

For one model released on July 24, 2026, no larger context window exists beyond the default, because both the default and the ceiling are 1M tokens. It can write up to 128k output tokens, and developers steer it mainly through effort, which climbs from `low` through `medium`, `high` and `xhigh` to `max`. Capability-critical tasks are the intended use of `max`. The model is Claude Opus 5 (`claude-opus-5`), introduced as a step-change improvement over Claude Opus 4.8.